Malik manages a group that writes Python services and a TypeScript frontend. He has been asking people in stand-ups whether they turn down Claude Code's file changes more often in one language than the other, and the answers are anecdotal.

Claude Code exports this through OpenTelemetry as `claude_code.code_edit_tool.decision`, a count of permission decisions for its code editing tools. Four attributes slice it:

- `tool_name`: `"Edit"`, `"Write"` or `"NotebookEdit"`
- `decision`: `"accept"` or `"reject"`
- `source`, meaning where the decision came from: `"config"`, `"hook"`, `"user_permanent"`, `"user_temporary"`, `"user_abort"` or `"user_reject"`
- `language`: the edited file's programming language, such as `"TypeScript"` or `"Python"`

Malik groups by `language` and `decision`, then adds `source` to see where each decision came from. Files with unrecognized extensions report `"unknown"`. Most Edit and Write calls refused by a `Read` or `Edit` deny rule are not counted.